Output from `/claude-api managed-agents-secure` is a report, not a set of applied fixes. The subcommand, part of the `claude-api` skill bundled with Claude Code, compares a Claude Managed Agents (beta) agent with "Secure your Managed Agents deployment". For each setting that should change, the report gives a recommended value. It also lists questions that only you can answer and states what the skill did not read. Making the changes remains your task.